The Claude Console agent builder is a visual interface for Claude Managed Agents, a beta feature of Claude Platform. Inside it, a developer creates an agent, configures it and tests it. Changes to the configuration are made interactively, so several versions can be tried before any code exists. When the agent is ready, the developer runs it from application code through the API. The builder itself is in beta on every model.